Having answered every question about her startup's first granted patent, a founder wants to know what happens to the answers and whether she must work out the fee dates herself. She is using `/ip-legal:portfolio --add` from the portfolio skill in the ip-legal plugin of Anthropic's claude-for-legal repository. After capture, the skill has Claude take three steps.

First, Claude computes the asset's next deadlines from the skill's rules. Second, if the rules for that jurisdiction aren't built in, Claude runs the `custom_rules` capture flow, which asks the user how maintenance works there. Third, Claude appends the asset to `assets:` in `portfolio.yaml`, the register kept at `~/.claude/plugins/config/claude-for-legal/ip-legal/portfolio.yaml`.

The computed dates are reference only. She still verifies them against the USPTO or the relevant registry before paying a fee.